After adding live customer support to a hotel chain's Android app, a build engineer sees errors saying that a class cannot be found, along with complaints about view binding. She needs to know whether to look at her code or her project setup.

For the Zoom Contact Center Android SDK, the answer in the Zoom plugin's Android troubleshooting guide points at setup. The Zoom plugin is a partner-built Claude plugin in the anthropics/knowledge-work-plugins repository. Its guide attributes `NoClassDefFoundError` and viewBinding errors to missing expected dependencies or missing view binding configuration.

The guide's fix has two parts. First, match the module requirements of the SDK package, so the dependencies it expects are present. Second, make sure the build config aligns with the current SDK release notes. She therefore compares her dependencies with the package's requirements and checks her build settings against the current notes.